`POST /v1/organizations/federation_rules`, the beta Create Federation Rule endpoint of the Claude API, takes a JSON body in this pattern:

```json
{
  "issuer_id": "fdis_01SDCCSbTxrXDpWc1phhtcfK",
  "match": {"claims": {"ref": "refs/heads/main", "repository_owner_id": "987654321"}},
  "name": "prod-deploy-pipeline",
  "oauth_scope": "workspace:developer",
  "target": {
    "service_account_id": "svac_01SDCCSbTxrXDpWc1phhtcfK",
    "type": "service_account"
  },
  "workspace_id": "wrkspc_01AbCdEfGhJkLmNpQrStUvWx"
}
```

The issuer and the target service account must already exist in the same organization, or the request is rejected with a 400 error. `name` is a slug of lowercase letters, digits and hyphens, and a duplicate returns 409. `workspace_id` is required unless `applies_to_all_workspaces` is true.